Kwame researches computer vision and needs the actual pictures from a participant's camera, and from a shared screen, inside his Linux C++ code. He also needs to know when the picture stops.

In the Zoom Video SDK, raw video and share data go to a dedicated delegate, `IZoomVideoSDKRawDataPipeDelegate`. The Zoom plugin's Video SDK Linux guide in Anthropic's knowledge-work-plugins repository outlines it:

```cpp
class VideoDelegate : public IZoomVideoSDKRawDataPipeDelegate {
public:
    virtual void onRawDataFrameReceived(YUVRawDataI420* data) override {
        // Process YUV420 frame
    }
    virtual void onRawDataStatusChanged(RawDataStatus status) override {
        // Video on/off
    }
};
```

`onRawDataFrameReceived` delivers each frame in YUV420 form, and `onRawDataStatusChanged` signals video turning on or off. Kwame passes an instance to `subscribe` on a user's pipe, from `GetVideoPipe()` for camera video or `GetSharePipe()` for a share.